**Worked example: one flagged margin assumption, from Claude Cowork to Claude for Excel**

An analyst attaches a folder containing an ACME valuation model in Claude Cowork. Claude reads the model, checks it against ACME's Q4 FY26 earnings release and call transcript, and returns a brief on what moved the stock, where the forecast missed and which cells to inspect.

In this illustration, revenue was $2.72B against the analyst's $2.61B forecast. Gross margin came in at 45.7% against an implied 42.4%, and Claude names that as the driver of the stock move. One assumption lacks support in the transcript: Assumptions!C7, which sets FY28E gross margin at 43.0%. Management did not guide FY28 on the call.

The analyst presses on that point with a follow-up prompt: "is my FY28 gross margin too aggressive? what did they actually say about out-year margins on the call". The relevant passage is the CFO's remark that "2026 is an investment year, benefits build into 2027", with nothing beyond it. The 60bp expansion in FY28E is therefore the analyst's own call.

Work then moves to the open workbook. When Claude flags Assumptions!C7 in the Claude for Excel sidebar, the analyst clicks the reference, and Excel jumps to that cell. The analyst checks the number there before agreeing to any change.

Having decided to keep the figure, the analyst signs off and types: "ok keep the 43% — build me best/base/worst around the margin range in a new Scenarios tab". Claude for Excel builds the three cases in that new tab, a step that comes only after the assumptions are approved.